**Domain is verified in Claude Enterprise. Same thing as claimed?**

No, they are separate steps. Verifying the domain proves that your organization owns it. Claiming is the further step that routes everyone signing in with that domain's address into your Claude Enterprise organization. Once claiming is implemented, every future sign-up on the domain lands inside your organization's controls.

Before turning claiming on, the domain must be verified, organization creation on it restricted, single sign-on enforced (not just configured), and provisioning live. Claiming cannot be reversed. The help center's domain-claiming and account-migration articles give the exact steps.